Capping spend at twenty-five US dollars for a Claude Managed Agents (beta) coordinator that can start dynamic workflow runs is done per session, at creation. Convert the dollars to cents and write the result as a string, so $25 becomes `"2500"`. That string goes in `amount`, beside `"currency": "USD"`, inside `max_list_cost`. The whole object is the `budget` argument of `sessions.create()`, shown here in Python:

```python
budget={"type": "limit", "max_list_cost": {"amount": "2500", "currency": "USD"}}
```